Server-side `fallbacks` is in beta on the first-party Claude API. Amazon Bedrock, Vertex AI and Microsoft Foundry do not support it. On Claude Platform on AWS it is unconfirmed, because the docs page does not name that platform, so the SDK middleware is the choice there. The beta depends on the value's form: `"default"` requires `server-side-fallback-2026-07-01`, and the array form works with either `server-side-fallback-2026-07-01` or `server-side-fallback-2026-06-01`.